**`data_retention_periods`**

The `data_retention_periods` update records that an organization's data retention periods setting was changed. It is one of the entry types in the `updates` array of a `claude_organization_settings_updated` activity in the Compliance API feed (`GET /v1/compliance/activities`). Both `current_value` and `previous_value` are optional arrays of objects, or null. Every object in `current_value` has three fields: `data_type`, a numeric `duration`, and `timescale`.

```json
{
  "type": "data_retention_periods",
  "current_value": [
    { "data_type": "chat", "duration": 30, "timescale": "day" }
  ]
}
```